Customer success managers at a software firm often need to look up the status of a bug in Jira, but the engineering director doesn't want Claude changing anything there on their behalf. Blocking Jira entirely would remove the lookups too. Per-tool connector permissions on a Claude Enterprise custom role let the role reach only part of a connector.

An admin opens the role under Organization settings > Roles, selects the Connectors tab and sets the Jira connector to "Custom." Its tools then appear as individual rows, and each can be set to "Always allow," "Needs approval," or "Blocked." With `search_issues` at "Needs approval" and every other Jira tool at "Blocked," members with the role can search Jira, confirming each call, and do nothing else there. Connector permissions are additive across roles, so a member who holds another role with broader Jira access keeps that access.